During a review of a disaster-recovery runbook for a hotel group's housekeeping-scheduling agents, a reviewer leaves one comment: "What happens to the credentials we set up?" The runbook covers loading a backup and renaming databases on self-hosted Claude Managed Agents, and it never mentions credentials.

The gap matters because this deployment uses workload authorization grants. In self-hosted Claude Managed Agents, a database restore, which replaces the deployment's database with a backup, can remove the credentials of those grants.

The fix to the runbook is a matter of order. A deployment that uses workload authorization grants should read the rollback rules for grants first, before the restore begins. The author adds that as a step ahead of stopping clients and loading the backup. The warning is conditional: it concerns deployments that use workload authorization grants, as the hotel group's does.